**Which key sets the auto approval mode for the built-in tools when I define a Claude Managed Agents agent in Ruby?**

Use `default_config`, inside the `tools` entry whose type is `agent_toolset_20260401`:

```ruby
agent = client.beta.agents.create(
  name: "Coding Assistant",
  model: :"claude-opus-5-6",
  system_: "You are a helpful coding assistant.",
  tools: [{
    type: "agent_toolset_20260401",
    default_config: {permission_policy: {type: "auto"}},
    configs: [
      {name: "web_fetch", enabled: false},
      {name: "web_search", enabled: false}
    ]
  }]
)
```

Setting this commits you to more code. Under the `auto` permission policy a tool call can pause for approval, so your program needs an event loop on the session's stream that answers paused calls. For an unattended run, that loop should answer `deny`. It should never answer `allow` to every call that pauses.